Priyanka mentors two junior developers who have begun letting Claude Code write their commit messages. One rewrites every message from scratch, and the other never reads them. She wants a sensible middle position to teach.

The README of Anthropic's Commit Commands Plugin gives best practices for `/commit`, the slash command that drafts a message, stages files and creates the commit. It says to use the command for routine commits during development and to review the staged changes before committing. It suggests letting Claude analyze the changes and match the repository's commit style. On the message itself, its advice is: "Trust the automated message, but verify it's accurate".

That settles both habits. The first junior can stop rewriting by default, since `/commit` examines recent commit messages to match the repository's style. The second needs to start reading each message and checking it against the changes.